**Keeping one bad item from blocking the queue**

A single faulty work item should not stop other managed-agent sessions from getting a Vercel Sandbox. In the Vercel self-hosted sandbox quickstart from anthropics/claude-quickstarts, two kinds of fault cause an item to be skipped while the queue is drained: a wrong environment and a wrong ID shape. The skip is performed by the webhook handler, the Vercel Function in `api/webhook.ts`, which logs the bad item and carries on with the rest.